A user researcher at a consumer software company is asked whether an assistant's tone should count in model selection, or whether technical skill alone should decide. She looks for a team that weighed both.

Anything, a startup whose agent builds apps for people who do not write code, cited both in Anthropic's case study. On the technical side, Anything software engineer Ahmad Jiha said, "Anthropic's specific focus around coding abilities is what drove Claude to the top for us."

Jiha then gave a second reason, about how users respond: "The warmth and personality of Claude models resonates with our users. That's why we default to Claude in the product." By his account, coding ability put Claude first for Anything, and its reception among users explains why it is the default in Anything's product.